# Code review: `cli_path` on a Windows build machine

The change under review configures the Python Claude Agent SDK. The `cli_path` option tells the SDK which Claude Code CLI file to launch.

```python
options = ClaudeAgentOptions(
    cli_path="C:\\Users\\you\\AppData\\Roaming\\npm\\claude.cmd"
)
```

**Reviewer:** This won't connect on `claude-agent-sdk` 0.2.124 or later. `claude.cmd` is the batch shim from the npm install, and on Windows the SDK rejects any `.bat` or `.cmd` CLI path with a `CLIConnectionError` reading `Refusing to execute batch script`.

**Author:** Is the npm install damaged?

**Reviewer:** No, the SDK refuses on purpose. Batch files run via `cmd.exe /c`, which re-parses the command line, so an argument value could execute injected commands. No dependable escaping exists for `cmd.exe`.

**Author:** Then I'll install Claude Code natively in PowerShell and leave the code alone:

```
irm https://claude.ai/install.ps1 | iex
```

**Reviewer:** The install isn't enough. Discovery is skipped while `cli_path` is set, so the SDK would keep using the shim. Either delete the option or aim it at a `claude.exe`. On x64 Windows, the `claude-agent-sdk` wheel bundles `claude.exe`, so installing the wheel is another way to get a native executable.

**Author:** Could the refusal still appear once the option is gone?

**Reviewer:** In one other case, where the machine has neither a bundled nor a native `claude.exe`. A source install on ARM64 Windows whose only `claude` on `PATH` is the npm shim is an example. If you keep `cli_path`, verify that the file exists and is the `claude` executable. A missing file raises `CLINotFoundError` instead, with your path in the text: `Claude Code not found at: /your/configured/path`.